**Q: I've reviewed plenty of analysis plans that never say what happens if the data aren't normal. I gather the clinical-trial-protocol skill does name assumption checks and a fallback?**

That's right. The statistical plan in Anthropic's clinical-trial-protocol skill (anthropics/life-sciences) lists three assumptions in Section 9.4.1 and a check for each. Normality is assessed with the Shapiro-Wilk test and Q-Q plots. Homogeneity of variance is assessed with Levene's test. Proportional hazards, the assumption checked for the Cox regression used on time-to-event endpoints, is assessed with Schoenfeld residuals.

If an assumption is violated, the plan turns to transformations or nonparametric tests. The primary endpoint analysis also has a diagnostics step that checks assumptions, examines residuals and identifies outliers.